**Too many failures, and no server name**

Wei builds dashboards for an engineering consultancy. Her chart counts every failed remote check that Claude Desktop sends to the OpenTelemetry collector. The total looks inflated, and she can't tell which server caused any of them.

With `otlpEndpoint` set and `otlpDesktopLogLevel` not `off`, Claude Desktop sends two events for failed checks on SSH remote sessions: `desktop_ssh_sandbox_check_failed` and `desktop_ssh_policy_check_failed`. A session can send an event more than once, which explains the inflated total. Both events carry `session_id`, Claude Desktop's ID for the session, so Wei should count distinct `session_id` values rather than raw events.

The events don't name the host. To learn which server was involved, she looks at the user attribution attributes, which identify the user, and asks that person.